A support engineer at a small software company has built a chat tool called `send_message`, and a colleague asks what happens when their setup also loads another integration offering a tool with the same name. The mcp-builder skill's best practices reference, in Anthropic's anthropics/skills repository, anticipates this: an MCP server may be used alongside other MCP servers, so each tool name should include a service prefix. The recommended format is snake_case (lowercase words joined by underscores) following `{service}_{action}_{resource}`. The engineer renames the tool `slack_send_message`, where `slack` is the service, `send` the action and `message` the resource. A tool for opening tickets in a code host follows the same rule and becomes `github_create_issue` instead of `create_issue`.